A support lead, Darnell, has access to his company's monitoring data but can't get answers from it. Every question about system behavior has to wait for one of the few engineers who can write the queries.

Grafana's Claude-powered intelligent assistant addresses this gap. It lets users extract insights from observability data, the measurements a system produces about its own behavior, by asking in natural language. Anthropic's article on the benefits of agentic coding presents Grafana's implementation as an example of democratized access to complex capabilities. According to the article, such analysis was previously possible only for people with specialized query language expertise. With the assistant, Darnell can put his question in ordinary words, and Claude constructs the appropriate queries and presents actionable insights, so he doesn't need to learn the query languages himself.